**`.claude/settings.json` and allowed commands in Claude Code**

`.claude/settings.json` is a file where you can allow specific commands so that Claude Code doesn't ask each time Claude runs them. It is useful for commands you trust, for example:

```bash
npm test
git status
```

Claude Code settings can be scoped at several levels, from organization-wide policies down to personal preferences.